# Status code reference for the eligibility list endpoints (beta)

Two Claude API requests retrieve the list that Anthropic publishes so platforms can check which end customers qualify for zero data retention (ZDR). In the Python SDK they look like this:

```python
client = anthropic.Anthropic()

# Request 1: find the newest version
page = client.beta.user_profiles.eligibility_lists.list(
    policy="efs_edc_20261119",
    limit=1,
)

# Request 2: fetch that version's file
file = client.beta.user_profiles.eligibility_lists.download(
    "elst_011CZkZEw1jJdr7oATSiWoB2"
)
```

Each needs the `platform-efs-attestation-2026-11-05` beta; the SDK and the CLI send it without extra code. The same status code can mean different things on the two requests.

| Code | Request | Response |
| --- | --- | --- |
| 404 | `list` | Confirm that your company accepted the Platform Zero Data Retention terms and that the credential belongs to the organization serving your end customers. Allow a few minutes for access. |
| 404 | `download` | Call `list` again and use the ID it now returns. |
| 403 | Either | The credential lacks the needed role, which is developer or higher. |
| 429 | `download` | The organization went past five downloads in a minute. Pause for 60 seconds. |
| 503 | Either | Send the request again. |

Two situations go to the account team: a 404 on `list` that continues after those checks, and a response whose `data` list is empty.

One 404 needs no fix. When Anthropic has told a company that its end customers apply to Anthropic directly, that company doesn't receive the list, and the 404 on `list` is the expected result.

A successful `list` call returns entries of `type` `eligibility_list`. Each carries `id`, `policy`, `created_at` and a `file` object holding `size_bytes` and `sha256`.